On the Claude Agent SDK, the merchant agent from anthropics/commerce-agents loads skills with the `Skill` tool rather than `load_skill`. Two pieces make that work. The prompt from `merchant_agent.prompt` keeps its skill index and gains `SKILL_TOOL_ADAPTER` (from `commerce_common/agent_sdk.py`), which redirects the model to `Skill`. The skill files under `../skills/*` are linked into the runtime directory's gitignored `.claude/skills/`, and `Skill` is allowed for those names in the options. The linking is done by `ensure_project_skills` in `merchant_agent_sdk`.